**Q: So is Anthropic saying the single agent loop is the correct architecture from now on, full stop?**

No. Anthropic's October 22, 2026 article on folding subagents into a main agent loop argues that as models evolve, the understanding of how best to use them and the guidance on best practice evolve too. For that reason, it says, any one architecture matters less than the principle behind it: "measure, change one thing at a time, and keep what holds up." The article reports that a single agent with skills frequently outperformed the subagent design on quality across several enterprise deployments, but it also states that subagents still have their place, including at the research frontier.